**Teardown succeeded, but the notes remain**

A developer of a gardening-advice app tears down a demo stack. `terraform destroy` finishes without errors, yet the agent's saved plant notes still exist. Earlier, a teammate had archived the store holding them.

Once someone archives a memory store (`anthropic_beta_memory_store`), the Anthropic Terraform provider stops managing it. A later `terraform destroy` succeeds while leaving the store in place, together with whatever documents are still inside.

Finishing the cleanup takes two API calls outside Terraform:

1. List memory stores with `include_archived` to find the archived store's ID.
2. Delete the store through the API using that ID.

A teardown script for demo stacks can add these calls after the destroy step, since a successful destroy doesn't establish that an archived store and its documents were removed.